Managed Agents, Claude's agent API, accepts web domain restrictions on three platforms: the Claude API, Claude Platform on AWS, and Claude Models on Google Cloud (Anthropic managed). The feature limits the hosts that `web_search` and `web_fetch` reach, and it is in Beta for all models on each of the three. Microsoft Foundry and Claude Models on Google Cloud (Google managed) do not list Managed Agents for this feature; only the Messages API appears for them.